Claude Tag, which lets people tag @Claude in threads in chat tools like Slack, had been in use by teams at Anthropic for several months as of the company's August 28, 2026 article. The article named three kinds of work those teams did with it: self-serving data analysis in shared channels, working through support tickets, and helping to find the root cause of tricky bugs.